**One lesson opened or nearly done: the same status**

A member who has just started the first lesson of a Claude Academy course and one who is close to the end look alike in Admin API enrollment data, because progress through lessons, time spent, quiz attempts and scores aren't included. Starting a lesson or taking a quiz gives both of them the `status.type` `in_progress`. Someone who has done neither on Claude Academy shows `enrolled`, and someone who withdrew from the course shows `withdrawn`.